# How to pull connector usage per member or per RBAC group

This guide uses the Claude API's Get Connector Usage endpoint, which returns per-connector metrics for an organization on a Claude Enterprise plan. The API key must have the `read:analytics` scope.

**1. Send a minimal request.** Pass the key as a Bearer token in the `Authorization` header and add the version header:

```bash
curl https://api.anthropic.com/v1/organizations/analytics/connectors \
    -H 'anthropic-version: 2026-10-21' \
    -H "Authorization: Bearer $ANTHROPIC_API_KEY"
```

**2. Read the two top-level fields.** `data` is the array of connector activity rows, sorted by connector name. `next_page` is an opaque cursor for the following page. A null `next_page` means that no more results remain.

**3. Group by member to see who used a connector.** The `-g` flag stops curl from interpreting the square brackets:

```bash
curl -g 'https://api.anthropic.com/v1/organizations/analytics/connectors?group_by[]=user_id' \
    -H 'anthropic-version: 2026-10-21' \
    -H "Authorization: Bearer $ANTHROPIC_API_KEY"
```

Rows now include `user_id`, a tagged user identifier such as `user_...`. The request in step 1 returns no such field, because `user_id` appears only when the request grouped by it.

**4. Group by RBAC group instead.** An RBAC group is a role-based access control group of members. Swap the parameter for `group_by[]=rbac_group_id`, and rows gain `rbac_group_id`, a tagged identifier of the form `rbac_group_...`. Its spelling matches the one that the spend-limits API uses. Like `user_id`, this field is absent unless the request named it as a grouping dimension.